**Q: Sessions won't start since we added `--use-anthropic-git-proxy`. What do I grep for?**

Search the runner's log for two signs. The first is the text `access denied by the git proxy`. The second is a git error that names an `api.anthropic.com` address containing `/git_proxy/`. These are the markers to look for when sessions fail to start on a Claude Code self-hosted runner that was started with `--use-anthropic-git-proxy`. A runner is the process that runs Claude Code cloud sessions inside your own network, as part of self-hosted environments, which are in public beta on Team and Enterprise plans. The flag is one way to handle a session's initial clone, meant for sessions whose repositories are all on github.com.